`vercel-labs/cma-chat-sdk` is the research analyst of the Chat SDK × Claude Managed Agents quickstart ported to Slack, offered as a template deployable with Vercel. Its deploy flow helps create a Slack app and a Redis store. It then asks for three values: `ANTHROPIC_API_KEY`, `CLAUDE_AGENT_ID` and `CLAUDE_ENVIRONMENT_ID`. These come from the Claude Console, and the last two can alternatively be obtained by running the template's setup script.